Turning off protection and removing a Claude Tag channel are separate Terraform applies. Trying both at once doesn't work, because the provider checks the value recorded in state and not the value newly written in the configuration. The argument involved is `deletion_protection` on `anthropic_beta_claude_tag_slack_channel`, and it has to be `false` in state before the removal is planned. The Claude Tag API is in beta, and access is limited to Claude Enterprise organizations.